The `index` value on streaming events shows the order of content blocks in a Claude Messages API response. In the example web search stream from `claude-opus-5-6`, index 0 is an introductory `text` block, index 1 is the `server_tool_use` block (the search call), and index 2 is the `web_search_tool_result` block (the results). The answer begins with a `text` block at index 3, and further blocks follow up to index 17.